# What a billing connection grants in Claude Platform OAuth

Claude Platform OAuth, a beta service whose endpoints and behavior can change, lets an app make Claude API requests that a customer pays for. The link between the app and the customer is called a connection, and the `billing:attribution` scope creates it. With that connection, the app bills the customer's Claude organization for the requests that the customer directs it to make. An older scope, `org:billing_attribution`, is deprecated, and `billing:attribution` replaces it.

A billing request carries one of two `scope` values: `billing:attribution` alone, or `billing:attribution offline_access`. Adding `offline_access` gets the app a refresh token. On a billing connection that scope is sent only next to `billing:attribution`, and `refresh_token` appears in the token response only when the customer approved it.

The requested scope is not echoed back. Whether the app exchanges an authorization code or refreshes, the response's `scope` field reads `workspace:inference`. Both grants also return `access_token`, a `token_type` of `Bearer`, and `expires_in`, a count of seconds no higher than `3600`. The field `refresh_token_expires_in`, also in seconds, is missing whenever `refresh_token` is missing. The connection's identifier, `connection_id` (such as `ocon_01HV9Z`), comes only from the `authorization_code` grant.

Identity and payment are separate matters for this access token. It authenticates as the app's own operator service account, inside the app's default workspace, which the API names the `connection_token_workspace_id` setting. The bill for a call to `/v1/messages` or `/v1/chat/completions` goes to the connection's customer. The token is accepted on a documented list of endpoints only, and every endpoint outside that list refuses it.